**Q: We run a maintenance system, an MES and a historian, and none of them are on the Claude for Manufacturing connector list. How does that data get in?**

Until you connect them, such systems reach Claude for Manufacturing as a scheduled export into a folder. That applies to a CMMS (maintenance management system), MES (manufacturing execution system), historian, quality system, planning tool, or a different ERP or CAD.

To look for a connection, say "connect our CMMS" or name the system. The `custom-connector` skill then works out the best available path and writes either the setup steps or the export specification for your IT team. Limble is one example of a system that publishes its own MCP server.